A developer of a product-catalog translation service runs a self-hosted Claude Managed Agents server against Amazon Bedrock. Her agents name `claude-opus-5-6`, yet the server asks Bedrock for an ID that begins with `us.anthropic.`, and her team wants the `global.anthropic.` IDs.

The prefix is the server's default on Bedrock. It places `us.anthropic.` before every model ID, and the result names a cross-region inference profile. To use another family of profiles, set `inference.model_id_prefix`. To map one particular ID, use `inference.model_id_overrides`, which pairs a Claude API ID with the ID in your account.

```yaml
inference:
  provider: bedrock
  region: us-east-1
  model_id_prefix: global.anthropic.
  #model_id_overrides:
  #  claude-opus-5-6: us.anthropic.claude-opus-5-6
```

Her case calls for the prefix, since she wants a different family of profiles. An override suits an account that has one model under a different ID, and both IDs in the pair must name the same model.